S&P Capital IQ and Daloopa connections let Claude refresh comparable company multiples without manual updates. Once either platform is connected, the user gives a prompt such as "Pull latest healthcare SaaS comps and update the valuation sheet." Comps are the comparable public companies used to benchmark a valuation, and refreshing them keeps that benchmarking current as public market multiples shift.